Why would a correct secret be rejected when a client posts it in a form-encoded token request from a Claude Managed Agents (beta) sandbox? If the secret travels in the body and the vault credential substitutes in headers only, the service sees the literal placeholder and responds with its own authentication error. Header-only is what the Claude Console gives the environment variable credentials created there. The remedies are enabling body injection in the Console form at creation or updating the credential with `{"injection_location": {"body": true}}`.